Removing box-checking and vanilla questions from recruiting leaves recruiters free to concentrate on finding the right person, which is the reasoning behind the statement "AI is actually making things more human." A related claim holds that AI carries no bias from past experiences and so brings built-in diversity by surfacing previously unseen candidates. Both positions were voiced by Braintrust's Chief Product Officer, Elena Luneva, in Anthropic's case study on how her recruiting company uses Claude.